Suppose a company already calls the Claude API directly and wants to reach Claude through its Google Cloud project. No conversion turns its current Anthropic organization, or any other existing one, into an organization for that purpose. The company begins by going through account setup to create a fresh organization, then cuts over to it. That is how a move to Claude Models on Google Cloud (Anthropic managed) works.